# Troubleshooting: `Can't mount proc on /newroot/proc` when sandboxing Claude Code in a container

**Situation.** Claude Code runs in your own Docker or OCI image, and you want its built-in Bash sandbox active inside that container as well. The built-in sandbox is the per-command layer that uses operating system primitives to restrict filesystem and network access for Bash, PowerShell, and Monitor tool commands.

**Is the combination supported?** Yes. You can layer the Bash sandbox inside a container to add per-command restrictions on top of the container boundary.

**What to check.** Find out whether the container is unprivileged. Unprivileged containers need the `enableWeakerNestedSandbox` setting, and its description is filed under this error text:

```text
Can't mount proc on /newroot/proc
```

**What remains yours to configure.** The nested sandbox is an addition to the container's own controls. In a custom container, the network policies, mounted volumes, and seccomp profiles are the ones you define. Organizations that already have container infrastructure or CI runners take this route more often than any other.

**If someone else hosts the container.** Several managed sandbox and remote execution services can run it for you. Hosting does not shorten the review, which is the same as for a container you operate yourself:

- Which paths are mounted writable?
- Which credentials and tokens can be reached from inside?
- What does the network egress policy allow?

**Remaining risk.** Anyone who can choose the commands Claude runs, for example through a malicious repository, can get around the sandboxed Bash tool, so the container's settings deserve attention even when the nested sandbox works.